**Solo practice here. My demand letters from the litigation-legal plugin read wrong. Which settings should I look at?**

Start with two sections of your practice profile, the file that the setup interview wrote. The cold-start-interview skill of the litigation-legal plugin, in Anthropic's claude-for-legal repository, says solo practitioners most often adjust the fee structure, meaning the contingency percentage or hourly rate, and the side default, meaning plaintiff or defense. The skill warns that "a wrong default there skews every demand-letter and chronology output." If your demand letters or chronologies feel off, open `~/.claude/plugins/config/claude-for-legal/litigation-legal/CLAUDE.md` and check whether the side and the fee terms recorded there match how you practice.